**I added `file=` to my `claude://code/new` link and nothing got attached. Bad encoding?**

Encoding may be fine, because the parameter isn't supported for this link yet. The Claude Desktop deep link `claude://code/new`, which starts a Claude Code session, accepts an optional `file` parameter defined as an absolute path to a file to attach, but it is not currently supported. Don't build a workflow that depends on it. The parameters you can use for Claude Code links are `q`, which prefills the composer, and `folder`, which sets the working directory after the user confirms it. File attachment does work in the Claude Cowork link, `claude://cowork/new`, where `file` takes an absolute path.